A catering firm's event-quote agent was set up with carefully chosen delegation options. An engineer moved it to a different delegation style, sending only the one option that mattered that day, and the remaining choices came back as defaults.

The cause is how Claude Managed Agents (beta) treats the `multiagent` block, which lets an agent hand work to other agents. Its stored block used the `coordinator` type, and the update used `multiagent_20261001`. Whenever `coordinator` appears on either side, in the stored block or in the update, no merging happens. The update replaces the stored block as a whole, and each setting it leaves out takes its default. The same applies in the other direction and when both sides are `coordinator`.

For the quote agent, the engineer should spell out every non-default setting in such an update. Merging occurs only when both blocks are `multiagent_20261001`.